Seed orders for a market farm go through an agent on `claude-fable-5-2`. The developer waits for each newly opened tab to settle, because it bounces from a blank page to the supplier's sign-in screen, and then reports the final address.

With the Claude API's browser use tool (`browser_toolset_20260801`), the `new_tab` result should give the address at which the tab was opened. The application returns a `browser_state` block listing its tabs, and the API takes the entry marked `active: true` to complete this template:

```text
Created new tab with tab_id: {tab_id}, URL: {url}. It is now the current tab.
```

A tab that started empty therefore goes in as `"url": "about:blank"`, not as the redirect target. The sign-in address gets reported afterwards, since later results carry whichever URL the tab shows at that point.